**We're on Google Cloud and want the agent's tools to run on our own machines. Do I just install `ant` on the host and start the prebuilt worker?**

Not on Claude Models on Google Cloud (Anthropic managed). For Claude Managed Agents (beta) self-hosted sandboxes on that platform, you write the worker yourself. The worker is the process that claims sessions and runs tool calls. Yours calls the Environments Work endpoints directly and authenticates with Google Cloud credentials.

Some setup steps therefore drop out: you don't generate an environment key, install the `ant` CLI on the worker host, or start the prebuilt worker. Start your own worker and give it the environment ID. Your own machine still needs the `ant` CLI or an SDK, because checking queue stats and creating sessions happen there.